**Q: `GET /v1/environments/{id}/work` on Claude Platform on AWS: I searched for an IAM action with "Work" in the name and came up empty. What authorizes it?**

A: The action is `GetEnvironment`. Its name refers to the environment even though the path ends in `/work`, which is why your search missed it.

The endpoint lists the pending work for a self-hosted sandbox in Claude Managed Agents:

```
GET /v1/environments/{id}/work
```

It became available on Claude Platform on AWS on June 10, 2026, with `GetEnvironment` as the IAM action that authorized it. Allow that action in the IAM policy of whichever identity makes the call.